# Input schemas in the Anthropic Ruby SDK

An input schema is a structured data class. In the Anthropic Ruby SDK it is written as a subclass of `Anthropic::BaseModel`, and it has two uses: tools and structured outputs.

```ruby
class TripRequest < Anthropic::BaseModel
  required :location, String, doc: "The city and state, e.g. San Francisco, CA"
  required :code, String, min_length: 3, doc: "Airport code (e.g., JFK)"
  required :price, Float, doc: "Price in USD"
  optional :max_stops, Integer, nil?: true
  optional :flexible_dates, Anthropic::Boolean
end
```

Each line of the class body declares one field. It starts with `required` or `optional`, then gives the field name as a symbol, then the type. A `doc:` argument attaches a description to the field.

## The four basic types

`String` holds text and accepts optional validation, such as the `min_length: 3` on `code` above. `Integer` holds whole numbers and `Float` holds decimal numbers. True/false values use `Anthropic::Boolean`, which, unlike the other three, carries the `Anthropic::` prefix.

## Presence and nil

Whether a field may be left out and whether it may be `nil` are separate settings. The keyword at the start of the line decides the first, and the `nil?: true` flag, which any field can take, decides the second.

| Declaration | May be omitted | May be `nil` |
|---|---|---|
| `required :field, Type` | no | no |
| `required :field, Type, nil?: true` | no | yes |
| `optional :field, Type` | yes | no |
| `optional :field, Type, nil?: true` | yes | yes |

In `TripRequest`, `location` has to be provided with a non-nil value. `flexible_dates` can be absent, but it cannot be `nil` when present. `max_stops` can be absent or `nil`.